Three drafted messages are enough to answer a whole field of job applicants: an interview invite, a hold for strong candidates still under consideration, and a decline. That low cost is one of two arguments for replying to everyone that appear in the hiring-screener skill of Anthropic's Small Business plugin. The other concerns the owner's reputation. An ignored applicant talks about it, and for a trade business in a mid-size town, the skill says, word gets to the person the owner hopes to hire the following year.